**`repo_resource_id` in a Python token rotation**

`repo_resource_id` is the variable that links the two steps of rotating a mounted repository's GitHub token in Claude Managed Agents (beta). The first step fills it with the ID of the first listed resource, a value such as `sesrsc_01ABC...`. The second step passes it as the first argument of the update:

```python
repo_resource_id = client.beta.sessions.resources.list(session.id).data[0].id

client.beta.sessions.resources.update(
    repo_resource_id,
    session_id=session.id,
    authorization_token="ghp_your_new_github_token",
)
```